**Seedance 2.0 i2v and R2V compared in the QuickDesign skill**

The QuickDesign skill, published in the anthropics/claude-plugins-community GitHub repository, guides Claude in generating videos through the QuickDesign CLI. Its model card for `seedance-2.0-i2v` (Seedance 2.0 Image-to-Video, or i2v) measures that model against `seedance-2.0-r2v` (Seedance 2.0 reference-to-video, or R2V).

*Where they match.* According to the card, i2v has the same duration grid as R2V, running from 4 to 15 seconds. Its resolutions and aspect ratios are also the same.

*Starting from one picture.* The i2v model takes a picture through `--image`. R2V cleanly accepts a single `--reference-image`, which from the user's perspective works exactly like i2v's `--image`. For that reason the skill holds that there is no scenario in which i2v is "simpler" enough to justify silently picking it over R2V.

*Inputs.* One `--image` is all that i2v accepts. It has no `image_urls[]` array, no `audio_urls[]` and no `video_urls[]`.

*Audio.* Native audio is supported in i2v, but the model offers no voice continuity primitive.

*Primitives.* The skill depends on three building blocks, and it states that R2V preserves all of them:

- The `@Image1` reference grammar is available.
- The `--reference-image` flag can be repeated for multi-product videos.
- The `--reference-audio` flag supplies voice continuity for multi-segment videos.

In the card's words, "i2v silently forfeits all three."